An Azure subscription owner wants Anthropic's Reader role gone, or an AWS admin wants to remove the `AnthropicVerification` role. Both roles are forms of verification access, granted when the cloud account was linked in Anthropic's Verification Portal. Either can be removed at any time, and the link stays in place. Before removing it, note that AWS accounts and Google Cloud projects can't be refreshed without that access. The instructions are on the account's page in the portal, under **How to revoke**.